With `ANTHROPIC_BASE_URL` set to the URL of a self-hosted Claude Managed Agents server, `ant` CLI commands fall into two groups. `ant beta:worker` commands reach the server through the variable, and they ignore `--profile`. Other `ant` commands use the developer's profile when they are passed `--profile cma-server`, where `cma-server` is the profile written by `cma-server-admin login`. The variable is set like this:

```bash
export ANTHROPIC_BASE_URL=https://cma.example.com
```

It stays necessary for both groups, since `ant` can otherwise send a request to `api.anthropic.com` even with the profile passed.